Late in a drafting session, a clinical research coordinator is asked which kind of comparison her trial makes, and she accepts the default without checking. The protocol's earlier text, however, describes a trial meant to show that the treatment is not worse than control.

The clinical-trial-protocol skill in Anthropic's life-sciences repository covers this conflict. During sample size prompting, the user picks superiority (the intervention is better than control) or non-inferiority (it is not worse), and superiority is the default. If Section 4 (Study Design) of the protocol and the user's answer name different designs, Claude is told to tell the user that they differ, so that the user can correct whichever one is wrong.

Keeping the superiority default counts as an answer. The coordinator's unchanged default therefore conflicts with Section 4's non-inferiority design, and the skill has Claude point out the difference to her.